The Azure CLI is an optional tool for working with Claude in Microsoft Foundry. Its purpose in this setup is to obtain Microsoft Entra ID tokens, which it does with this command:

```bash
az account get-access-token
```

Unlike the active Azure subscription, the Foundry portal access and the Azure RBAC role on the Foundry resource, the Azure CLI is marked as optional among the prerequisites.